A tool on an MCP (Model Context Protocol) server can advertise the shape of its results as a JSON Schema. The Rust weather server does this because each of its tools returns structured content next to its text. In the `rmcp` Rust SDK, the helper that builds this results schema is `schema_for_output`, imported from the `tool` module under `handler::server`:

```rust
use rmcp::handler::server::{tool::schema_for_output, wrapper::Parameters};
```